**Glossary: dashboard and alert terms in the metrics-review skill**

These terms are used as in the metrics-review skill of Anthropic's product-management plugin, found in the GitHub repository anthropics/knowledge-work-plugins.

**North Star metric.** The metric at the top of the skill's hierarchy. In the recommended five-tier dashboard it occupies the top row, shown with a trend line and target.

**L1 metrics.** Health indicators for acquisition, activation, engagement, retention, revenue and satisfaction. Their scorecard forms the second row. Key funnels or conversion metrics come next in the third row, and recent experiments and launches follow in the fourth.

**L2 metrics.** Diagnostic metrics. They sit in the bottom or drill-down tier, together with segment breakdowns and detailed time series used for investigation.

**Vanity metric.** A figure that always rises yet says nothing about health. Total page views and total signups ever are the examples given.

**Output dashboard.** A dashboard that tracks what the team did, such as PRs merged or tickets closed, in place of outcomes for users and the business. Like vanity metrics, it is an anti-pattern.

**Threshold alert.** One of three alert kinds for metrics that need immediate attention. It fires when a metric falls below or climbs above a critical threshold, for instance conversion < 5% or error rate > 1%.

**Trend alert.** An alert triggered when a metric shows a sustained decline over multiple days or weeks.

**Anomaly alert.** An alert triggered when a metric deviates significantly from its expected range.